**How long can a tap-mode recording run in Claude Code? Does it keep listening forever if I forget the second tap?**

It won't run indefinitely. A tap-mode voice recording in the Claude Code CLI normally ends with your second tap, but it can also end without one.

Two automatic limits apply. The recording stops by itself once 60 seconds pass with no recognized words, and it also stops when it reaches 10 minutes in total.

Your own actions can end it too. Sending the prompt stops the recording, and so does editing the prompt. If you walk away after tapping once and no words are picked up, the 60-second limit ends the recording. When a recording stops by itself, the words so far stay in the prompt unsent and the footer gives the reason.